**Q: Trespass to land: what elements does the claude-for-legal claim-chart template use?**

Three. The element templates of the claim-chart skill, part of the litigation-legal plugin in Anthropic's claude-for-legal GitHub repository, take their trespass baseline from Restatement (Second) of Torts § 158. First, the plaintiff possessed the land. Second, the defendant intentionally entered it, or caused a thing to enter it. Third, the entry occurred without consent or privilege.

These three elements are a starting list, not controlling law. The templates tell the user to confirm them against the jurisdiction's pattern jury instruction or governing statute before mapping, and to edit the list if that instruction adds, drops or rewords an element.